# Decision guide: GitHub and network access for Claude Code cloud sessions under the unified HIPAA configuration

This guide applies to Claude Enterprise organizations that have applied the unified HIPAA configuration, the setting for organizations with a Business Associate Agreement (BAA) with Anthropic. GitHub access and network access can each give cloud sessions an outbound path, and the BAA doesn't cover data that leaves by either route. Review your own network policy before making any of the choices below, and skip those you don't need.

**Did network egress stay on?** Applying the configuration turns network egress off, unless an Owner accepted its terms and that acceptance is on record. If **Allow network egress** is still on at **Organization settings > Capabilities**, turn it off or change the rows you no longer want. Sessions in personal environments rely on those rows, as does code execution in chat and Cowork.

**Do developers need to connect a github.com account?** If they do, turn GitHub back on at **Organization settings > Connectors** and accept the notice. If you leave it off, sessions can still use GitHub accounts that developers connected before the configuration was applied.

**Will sessions push to a GitHub organization that isn't linked yet?** If so, link it at **Organization settings > Git providers**. Three conditions apply:

- GitHub must be turned on under **Connectors** at the time of linking.
- The person who makes the link must be an owner of that GitHub organization.
- The GitHub organization must have the Claude GitHub App installed, with access to each repository that sessions push to.